**Where does a Claude Managed Agents session actually execute code? Do I need to provision servers?**

With cloud sandboxes, the code executes on infrastructure that Anthropic manages. A cloud sandbox in Claude Managed Agents is an isolated Linux container, and it is the place where a session's tools and code run. When the agent issues a shell command or executes a script that it wrote, that work happens in the container, so you aren't the one hosting it.

Plan for a Linux environment when you decide what the agent should run there. If the tool calls have to run on your own infrastructure, Managed Agents has a separate option for that, called self-hosted sandboxes.